**New to Zoom's API here. I pass a userId in my request and get "Invalid token" back. What am I missing?**

That error points to a User OAuth app that should be sending the `me` keyword in place of a userId. In the Zoom REST API, `me` behaves differently depending on the app type, and the Zoom plugin's `build-zoom-rest-api-app` skill states both rules firmly:

- User OAuth apps must use `me`.
- Server-to-Server (S2S) OAuth apps must not use `me`.

Check which type of app issued your token. If it is User OAuth, replace the userId with `me`. The opposite rule matters if you later move the same code to an S2S OAuth app, where `me` has to come out.